**Silent breakage across CAD documents**

A parameter change can travel beyond the model being edited and break things without any visible sign. The exposure arises when a CAD model points to geometry held in a different document, with an assembly context and a derived part as examples. Such links are called external references. Anthropic's Claude for Manufacturing plugin has its design-space-explore skill look for them a single time, at the level of the whole model, during the parametric check, and note the finding as `external_references_present`.